Successful requests with more than 200K input tokens are the evidence that Claude Desktop is using a 1M context window through an LLM gateway. A second sign is required in setups that rely on `supports1m` or on a 1M mark in the gateway's model list: `context-1m-2025-08-07` has to appear in the requests' `anthropic-beta` header. An administrator tests from a new session on the 1M window and confirms these results in the gateway's logs.